Mateo likes Claude Code to attach to his editor whenever he launches it from a separate terminal window. He searched `/config` for a toggle while working in VS Code's built-in terminal and didn't find one. He also wants to skip the attachment once, for a screen-shared demo.

The setting is the global config key `autoConnectIde`, stored in `~/.claude.json`. In `/config` it is labeled **Auto-connect to IDE (external terminal)**, and it appears there when Claude Code runs outside a VS Code or JetBrains terminal. Mateo should open `/config` from his separate terminal to see it.

For the demo he can leave the saved value alone. `CLAUDE_CODE_AUTO_CONNECT_IDE` is a per-session override that takes precedence over the key for one session. It works in either direction, so it can stop the connection when the key is `true` or cause it when the key is `false`.